An irrigation-scheduling agent for farms reaches Claude Opus 5.5 through Amazon Bedrock. Its developer has saved the request bodies from several long conversations and hopes to feed them to a ready-made replay script to see where reasoning disappears.

That script, `drop_block_probe.py`, cannot help here. It is first-party only: it authenticates against `/v1/messages` with `ANTHROPIC_API_KEY` or `ANTHROPIC_AUTH_TOKEN`, and it cannot replay captures taken on Amazon Bedrock or Google Cloud Vertex AI.

Preserved-thinking drops, which happen when an edited history no longer matches a `thinking` block's `signature`, are measured differently on those two platforms. The developer runs the account's own client and reads `input_transformations` from its responses. A `thinking_dropped` entry with `reason: "prefix_binding_mismatch"` marks a drop. Platforms that offer the `thinking-binding-controls-2026-08-01` beta use the same name but take it differently, so availability and delivery need checking on Bedrock.